# Decision guide: which SEP-1330 enum definition describes your choice?

Model Context Protocol (MCP) proposal SEP-1330, created 2025-08-11, put forward a meta-schema in which `EnumSchema` is a `oneOf` of five definitions. Two questions select among the four new ones: does the user choose one value or several, and do the values need display names? The proposal is Final and historical, so check the current MCP specification before you implement.

| Need | Definition | Required properties |
| - | - | - |
| One value, no display names | `UntitledSingleSelectEnumSchema` | `type` (`"string"`), `enum` |
| Several values, no display names | `UntitledMultiSelectEnumSchema` | `type` (`"array"`), `items` |
| One value, display names | `TitledSingleSelectEnumSchema` | `type` (`"string"`), `anyOf` |
| Several values, display names | `TitledMultiSelectEnumSchema` | `type` (`"array"`), `anyOf` |
| Existing `enumNames` style | `LegacyEnumSchema` | `enum`, `type` (`"string"`) |

**Values such as "Red" that read well alone.** Choose an untitled definition. For a single pick, `enum` must be an array of strings holding at least one item, and the optional extras are the strings `title` and `description`.

**Values such as "#FF0000" that need a label.** Choose a titled definition. In the meta-schema, the single-select and multi-select titled definitions differ in their `type` constant. Each requires `anyOf` directly on the schema object and accepts optional string `title` and `description`. The proposal's own titled examples use other placements (`oneOf` for single select, `anyOf` inside `items` for multi-select), which is a further reason to consult the current specification.

**Strictness.** All four new definitions set `additionalProperties: false`, so unlisted keys are rejected.